Generic examples in a Claude Code launch message don't turn readers into users. What works is a request that points at the code the team actually maintains, for instance "fix the flaky test in `auth_test.go`", with the file name taken from the company's own repository. For that reason, the checklist in the Claude Code communications kit has the admin pick one concrete first task, a genuine bug or file, before the announcement goes out.